`subagents._run_tools` handles subagent tool dispatch in the support-desk example of Anthropic's single-agent-loop-kit repository. The audit dated 2026-10-08 found a flaw in it that predated the audit's changes, and the plan recorded it this way:

```
`subagents._run_tools` passes any tool name to the backend, not just the agent's declared tools.
```

According to the plan, the problem goes away as the remaining subagents fold into the main agent, or it can be fixed on its own.